# How to budget a project on a Claude Mythos model

**Step 1: Obtain access.** Claude Mythos 5.2, Claude Mythos 5.1 and Claude Mythos 5 have limited availability. Only organizations verified through one of Anthropic's verification programs can use them, and the Cyber Verification Program is one example. Apply to the program that covers your use case.

**Step 2: Price the asynchronous work.** The Batch API handles large volumes of requests asynchronously at half price. Input / output rates per million tokens (USD) are $4 / $20 for Mythos 5.2 and $5 / $25 for Mythos 5.1 and Mythos 5. Claude Fable 5.2 matches the first pair, while Fable 5.1 and Fable 5 match the second.

**Step 3: Compare other models' batch rates.** Claude Opus 5.6 and 5.5 cost $2 / $10, and Opus 5, 4.8, 4.7, 4.6 and 4.5 cost $2.50 / $12.50. Claude Sonnet 5.6, 5.5 and 5 cost $1 / $5, Sonnet 4.6 costs $1.50 / $7.50, and Haiku 4.5 costs $0.50 / $2.50.

**Step 4: Price repeated context.** With prompt caching, a hit is a request's retrieval of previously stored prompt content, and its price varies by model. A million hit tokens costs $0.20 on Mythos 5.2 and Fable 5.2, and $0.25 on Mythos 5.1 and Fable 5.1. The same volume costs $0.20 on Opus 5.6 and 5.5, and $0.10 on Sonnet 5.6 and 5.5.

**Step 5: Separate the speed-sensitive traffic.** Fast mode on Mythos 5.2 offers up to 2.5x higher output tokens per second at $16 / $80. It can't be used with the Batch API, so budget it as its own line.